Holding a Business Associate Agreement (BAA) with Anthropic does not lift the restriction on protected health information. An organization that processes such information gains no access by accepting the terms on Claude Platform, Claude Platform on AWS, or Claude Models on Google Cloud (Anthropic managed). On Claude Models on Google Cloud (Google managed) and Amazon Bedrock, having a BAA means the program is currently unavailable. The program subject to these limits is Enterprise Frontier Safeguards, which is in beta.